A help desk lead at a university foundation notices a pattern: staff can sign in to the Claude Office add-in from Excel in the browser, but desktop Office fails with `AADSTS50011`. The foundation uses its own Entra app registration, and the claude-for-msft-365-install plugin describes what each of that app's two redirect URIs does.

`brk-multihub://pivot.claude.ai` is used by the NAA (nested app authentication) broker in desktop Office and Outlook web. Leaving it out causes `AADSTS50011` at sign-in, which matches the desktop failures.

`https://pivot.claude.ai/msal-redirect.html` is the single-page application (SPA) fallback. It serves Excel, Word and PowerPoint on Office for the web, because those hosts don't inject the NAA bridge.

The fix is to add the `brk-multihub://pivot.claude.ai` URI under the app's Single-page application platform and keep the second URI there as well.